A test script at a podcast production company was pointed at the wrong server and filled the show-notes deployment with junk sessions. The team runs self-hosted Claude Managed Agents, has a database backup from before the accident, and is happy with its current software version.

Restoring that backup doesn't require a rollback. Self-hosted Claude Managed Agents supports a database restore without changing releases. The restore steps speak of an "old" release and a "new" release because they also cover rolling back an upgrade. When the release stays the same, both words refer to the one release that the team runs.

The restore isn't selective, though. It discards everything that clients have written since the backup started, so the producers' legitimate work from that period goes away together with the junk.